**Q: Our team has a style guide, so I assume it beats everything else when the comps-analysis skill formats a spreadsheet. Correct?**

No, a style guide ranks third. The comps-analysis skill in Anthropic's anthropics/financial-services repository, which guides Claude in building comparable company analyses, orders formatting guidance this way:

1. The user's explicit formatting preferences
2. Formatting from any uploaded template files
3. Company or team style guides
4. The skill's own defaults

So your style guide outranks the skill's built-in fonts, colors and number formats, which are optional suggestions used only if no other guidance is provided. An uploaded template takes priority over the style guide, though, and an explicit preference from the user takes priority over both.